**I'm clicking around the Google Cloud console, a bit lost. Where do the two Claude offerings show up, and where do I manage them afterwards?**

Claude Models on Google Cloud (Anthropic managed) is the option labeled **Anthropic managed** in the Google Cloud console. Its management console is the Claude Console at `platform.claude.com`, and you open that from the Google Cloud console.

Claude Models on Google Cloud (Google managed) is found under Model Garden, listed as Claude models. For that offering, the Google Cloud console itself is the management console. In short, both can be found in the Google Cloud console, and only the Anthropic managed offering takes you on to the Claude Console.